Some bills from a moving company list two charges and others list fifteen: boxes, tape, stair fees, hours. A developer building a relocation-expense tracker currently gets all of them back from Claude as one long string and cuts it up by hand.

Structured outputs, which make Claude's response follow a schema sent with the Claude API request, can hold repeated records. In the Anthropic Python SDK, write one Pydantic `BaseModel` for a single charge and refer to it as a list in the parent model:

```python
from pydantic import BaseModel


class LineItem(BaseModel):
    description: str
    quantity: float
    unit_price: float


class Invoice(BaseModel):
    invoice_number: str
    total_amount: float
    line_items: list[LineItem]


response = client.messages.parse(
    model="claude-opus-5-6",
    max_tokens=4096,
    output_format=Invoice,
    messages=[{"role": "user", "content": f"Extract invoice data from: {invoice_text}"}],
)
```

`client` is `anthropic.Anthropic()` and `invoice_text` is the mover's bill. Only `Invoice` goes to `output_format`; `LineItem` is included through the `line_items` field and is not passed separately.